The `web_search` tool in the Claude Messages API depends on an organization-level setting that an administrator can turn off in the Claude Console. With that setting off, any Messages API request that lists the tool is rejected with HTTP 400 and the error type `invalid_request_error`. The message states that web search is not enabled. The failure applies to the request itself and does not arrive as an error code inside a search result.